Teams using Rails or RSpec may want a Ruby language server that can be extended for those tools. Ruby LSP Rails, RSpec and other community extensions are supported through an add-on system designed to be extensible. That add-on system is a feature of the Claude Code plugin built on Shopify's open-source implementation and published in the Claude marketplace as Ruby LSP.